**Looking up Confidence docs and SDK guides while working**

When a developer needs to check how Spotify Confidence works, or how to integrate one of its SDKs, the answer can be searched for from inside Claude Code. Both the platform's documentation and its SDK integration guides are searchable there, so the lookup does not require stepping out of the current workflow. This search is one of the features of the Confidence plugin for Claude Code.